**Q: I contribute from forks, sometimes on GitHub and sometimes on GitLab. Anything special about Claude Code's `/ship` for that?**

Yes, and the rules vary by host.

On GitHub, add a remote for the parent repository. If you can't push to the parent, a watch (Claude's ongoing work on the pull request's checks, conflicts, and comments) runs only until another person comments or reviews.

On GitLab, Bitbucket, and Azure DevOps, Claude can't see the checks or comments of a pull request from a fork. You also name the base in the command:

```text
/ship upstream/main
```

For a fork, open the pull request yourself first: commit on a branch other than the default branch, push it, open the pull request on your host, then type `/ship`.